Score ranges on Anthropic's internal defect-search benchmark show the lowest and highest F1 across a configuration's ten runs on Claude Managed Agents. Among configurations that did not use Claude Fable 5.2 and averaged above 0.80, every pair of ranges overlapped. Their prices were far apart. A Claude Opus 5.5 orchestrator with Claude Sonnet 5.5 subagents averaged $139 USD per run (0.831, range 0.814 to 0.850), while Claude Fable 5.1 alone at `high` effort averaged $716 USD (0.847, range 0.829 to 0.861).